**Drafting a rollback runbook for self-hosted Claude Managed Agents. Is there any feature that needs checking before step one?**

Yes: workload authorization grants. If your deployment uses them, the runbook should open with reading the rollback rules for grants, ahead of choosing a method or touching any configuration file. Returning to the old release carries two risks for grants. Their credentials can be lost, and access that you removed can come back. Put the check at the very top so that whoever runs the procedure reads those rules before continuing, not after the old release is already running. The step applies to deployments that use workload authorization grants.